**Q: My desktop extension misbehaves in Claude Desktop and I can't see why. Where are the logs?**

They are in the Extensions settings panel. To debug a desktop extension, which is a local MCP (Model Context Protocol) server packaged for one-click install, turn on debug logging in Claude Desktop's settings, then open the Extensions settings panel and read the extension logs there. If the problem looks like it concerns the protocol itself, the MCP debugging guide covers protocol-specific troubleshooting.